**Worked example: where did 187,000 input tokens go?**

The Claude Cookbook prompt caching tutorial (published August 14, 2024) ran Python code against `claude-sonnet-4-5`. It installed dependencies with `%pip install anthropic bs4 --quiet`, created a client with `client = anthropic.Anthropic()`, and sent Pride and Prejudice, roughly 187,000 tokens, along with a one-line question about the title. Prompt caching, which stores prompt context for reuse, was enabled by marking the book's content block with `"cache_control": {"type": "ephemeral"}`.

Two of its calls reported these usage stats:

| Call | `input_tokens` | `cache_creation_input_tokens` |
|---|---|---|
| Non-cached, no `cache_control` | 187,363 | not printed |
| First call with `cache_control` | 16 | 187,347 |

A reader looking only at `input_tokens` might conclude that the second request dropped the book. The arithmetic shows otherwise: 16 + 187,347 = 187,363, the same total as the baseline. The cached tokens were reported in their own field and left out of `input_tokens`.

Two usage fields describe cache activity in a Claude API response:

- `cache_creation_input_tokens` is the number of tokens written to the prompt cache.
- `cache_read_input_tokens` is the number of tokens read from it, which makes it the field that confirms a cache hit (a call served from an existing entry).

A helper that prints all three input figures gives the full picture for any response returned by `client.messages.create(...)`:

```python
def show_usage(response):
    usage = response.usage
    print("input:", usage.input_tokens)
    print("written to cache:", getattr(usage, "cache_creation_input_tokens", 0))
    print("read from cache:", getattr(usage, "cache_read_input_tokens", 0))
```